MCP server prompts in Claude Code changed in two ways in version 2.1.288. A re-authenticate prompt now appears when an MCP server asks for more OAuth scope during a tool call. URL prompts from servers that can't report when the user is done now wait for "I'm done, continue" before the tool call continues, so that the user can finish in the browser first.